A build system at a mobile banking app vendor has many workers, and each one resends the permitted address list for Claude every few seconds "just to be safe". The calls began returning 429, even though the content rarely differs.

The IP allowlist endpoints of Claude Platform's Admin API, in beta under the header `admin-ip-allowlist-2026-10-22`, are rate limited per organization. Reads get 300 requests per minute and writes get 60 requests per minute. A write counts against the 60 even when it leaves the list unchanged, which explains the failures. These allowances are tracked apart from the rate limits on other Admin API endpoints.

On a 429, the caller should pause for the time given in the `retry-after` header. The team can also have workers read with `GET /v1/organizations/ip_allowlist` and send `POST /v1/organizations/ip_allowlist` only when their list differs.